**Filling in a feature matrix for Claude Platform. What goes in the ZDR and HIPAA columns for context editing?**

Enter "Eligible" under zero data retention (ZDR), with a note that restrictions apply to Covered Models. Enter "Not eligible" under HIPAA. The two statuses differ, so one shouldn't be copied from the other, and the Covered Models caveat belongs next to the ZDR entry.

Context editing is the beta Messages API feature that clears tool results or thinking blocks from conversation history, and it requires the `context-management-2025-06-27` header. These data handling terms cover `/v1/messages` with `context_management`. If your matrix has a details column, add that context edits are applied in real time.